**I'm going through Anthropic's Deal Desk workshop for the first time. Am I right that the Brightline Motion memory says to score integration complexity once the letter of intent is signed?**

No, the timing is the reverse. The Brightline Motion entry, a fictitious seed memory in the Deal Desk Claude Managed Agents workshop (anthropics/cwc-workshops), says: "Any target with bespoke internal systems gets an integration-complexity score BEFORE LOI." LOI stands for letter of intent. The entry adds "Weight this heavily" and calls integration risk "the silent killer" of M&A deals. In the invented Brightline deal, the integration problem surfaced only after the LOI was signed, and the acquirer walked away. The scoring rule applies specifically to targets that have bespoke internal systems.